**Q: So if I flip the case switch from Base to Bull in a model from the dcf-model skill, the stock price, share count and net debt shouldn't change. Is that right?**

Right. In the dcf-model skill of Anthropic's financial-services repository, the Market Data part of the DCF (discounted cash flow) sheet is labeled as not case dependent. It holds the current stock price, shares outstanding in millions, market cap calculated by formula, and net debt, shown as net cash if negative. The switch itself is the case selector cell in row 4 of the header, where 1=Bear, 2=Base and 3=Bull. Row 5 holds a case name display driven by an IF formula on that selector, so it shows "Bear", "Base" or "Bull".